**Choosing a subagent that you can resume later (Claude Agent SDK)**

If your application must resume a subagent after it finishes, pick either a custom agent or `general-purpose`, and avoid relying on the built-in `Explore` and `Plan` agents. Resuming depends on knowing the subagent's ID, and those two built-ins can leave it out of their result text. The ID normally arrives on completion, inside the result of the Agent tool (the tool Claude calls to start subagents), as a text block containing `agentId: <id>`.